A clinical researcher drafting a Phase 3 drug trial knows that her compound causes certain side effects, and she wonders how the protocol should handle reactions that everyone already sees coming. The file `FDA-Clinical-Protocol-Template.md`, an asset of the clinical-trial-protocol skill in Anthropic's anthropics/healthcare GitHub repository, addresses this. It is a template for Phase 2 and 3 trials run under an FDA Investigational New Drug (IND) or Investigational Device Exemption (IDE) application.

Its section 8.3.3.3, Expectedness, defines expected adverse reactions as adverse events (AEs) that are known to occur for the study intervention being studied. Being known does not excuse them from collection. The template says they should be collected in a standard, systematic format, using a grading scale based on functional assessment or on the magnitude of the reaction. Her draft therefore needs a consistent collection format and such a scale for those familiar effects.